A head of legal at a shipping firm asked a practical question before adopting a contracts tool: would it only respond when someone typed a request, or would it also notice things during weeks when her team was buried in a negotiation?

The Commercial Counsel plugin in Anthropic's claude-for-legal repository does both, through two separate mechanisms. Interactive commands, such as `/commercial-legal:review [file]`, run when a user invokes them and are meant for working a matter. Scheduled agents cover "what moves while you're not looking," and there are three of them.

The renewal-watcher agent watches the renewal register, by default weekly on Monday. The deal-debrief agent checks recently signed agreements for deviations from the team's playbook, also weekly on Monday by default. The playbook-monitor agent watches the deviation log and is triggered by data after each deal-debrief run.